A ceramics teacher wants a piece of code-generated art to show her students, then to email to a colleague who has never installed a development tool. She worries that it will need setup on each machine. The algorithmic-art skill in Anthropic's GitHub repository anthropics/skills addresses this by having Claude deliver the artwork as one HTML artifact that works immediately in three ways. In claude.ai it appears as an interactive artifact and runs instantly. Saved as a file, it opens in any browser with no server needed. To share it, she sends the HTML file itself, which is completely self-contained. The skill embeds everything inline in that single file, and the only import is the p5.js library loaded from a CDN.